Ticket sales for a concert venue open at noon, and the seating-help chatbot, which calls Claude Haiku 4.5 through Amazon Bedrock, has to stay reachable during the rush. Its developer is sketching code that hops between regions by hand.

Bedrock's global endpoints fit this goal, since they route requests dynamically for maximum availability. Starting with Claude Sonnet 4.5, Claude Haiku 4.5, and Claude Opus 4.5, Bedrock offers two endpoint types. The other type, the regional endpoint, guarantees data routing through specific geographic regions and includes a 10 percent premium over global endpoints. The venue needs availability and has no reason to pin a region, so the global endpoint avoids that premium.

Implementation details depend on which Bedrock interface the app calls: Claude in Amazon Bedrock covers `bedrock-mantle`, and Claude on Amazon Bedrock covers `bedrock-runtime`.